**Can I treat `403 user_profile_billing_not_authorized` as the only sign that a customer has been unlinked?**

Not if you ever send requests with the customer's own access token. In Linked billing, part of the Claude Platform OAuth beta service, a request that bills an unlinked customer gets `403 user_profile_billing_not_authorized`. When the request authenticates with that customer's access token, it can come back as `401 authentication_error` in place of the 403, so a handler watching for just one code would miss some cases.

Unlinking makes the connection's OAuth tokens stop working. They have no further use, and you can delete them from your secret store.